UK teacher supply had been pushed to a critical state by workload pressures. That finding appeared in Anthropic's customer story about Dolly, an education company that uses Claude to grade assignments for teachers, alongside a description of educators carrying stacks of papers home and giving up evenings and weekends to administrative tasks. The story attributed the teacher supply finding to the National Foundation for Education Research.